A status line hook command that needed the name, path, branch and original repo directory of a `--worktree` session could read them from a new `worktree` field as of Claude Code 2.1.69, released March 5, 2026. Hooks also learned which agent was involved: subagents supplied `agent_id`, while both subagents and `--agent` supplied `agent_type`. For reacting to the moment when CLAUDE.md or a file matching `.claude/rules/*.md` entered context, the release provided an event named `InstructionsLoaded`.